An educator who wants to watch Delegation, Description, Discernment, and Diligence used together on a real teaching task, from start to finish, can find that walkthrough on Claude Academy. The video covers the whole 4D workflow end to end and belongs to a lesson that runs 8 minutes. That lesson, part of the course AI Fluency for K-12 Educators, is titled "Tying it all together."